**One flaw, penalized twice**

An answer from a Claude-powered app invents an API parameter and fails two rubric lines for it: one forbidding fabricated parameters and another requiring that every parameter mentioned be real. A single mistake has now been counted two times, because both criteria measure the same underlying thing. The way to prevent this in an eval is to compare the proposed criteria with one another and confirm that each measures something separate, which amounts to checking the rubric for double-counting.